An entity that sues over patents, claiming that a Contribution or the Anthropic product it went into (the "Work") directly or contributorily infringes, loses the patent licenses that the agreement gave it for that Contribution or Work. Termination takes effect on the filing date, and a cross-claim or counterclaim in a lawsuit triggers it as well. The rule closes Section 3 of the Individual Contributor License Agreement, version 2.2, for Claude for Financial Advisors.